# Annotated Python: three helpers for wait calls with Claude API async tools

With async tools on the Claude API (on a model that supports them), Claude waits for a slow custom tool by calling the wait tool. The response has a `stop_reason` of `tool_use` and a block named `wait`, whose optional `timeout_seconds` input limits that one wait. The API doesn't act on that input. To *hold* the call is to leave it unanswered for a while. These plain Python helpers are application code.

```python
def should_hold(call_running, other_call_in_response):
    return call_running and not other_call_in_response

def hold_limit(wait_block, max_wait_seconds):
    timeout = wait_block["input"].get("timeout_seconds")
    limits = [v for v in (timeout, max_wait_seconds) if v is not None]
    return min(limits) if limits else None

def wait_content(has_late_result, call_still_running, seconds_held):
    if has_late_result:
        return "A result arrived."
    if call_still_running:
        return f"No news. The wait ended after {int(seconds_held)} seconds."
    return "No call is running."
```

`should_hold` refuses when nothing is running, since no result can arrive. It also refuses when the response calls another tool, including a server tool or MCP connector call with no result. One message answers all of a response's calls, so a hold would delay that tool's first result. A hold ends at the earliest of a result to send, a user message or the time limit.

`hold_limit` picks the smaller of `timeout_seconds` and the wait tool's `max_wait_seconds`. `None` means no limit, so consider substituting your own. A wait longer than the cache's lifetime loses the cache. Claude can call `wait` again after a limit passes, so abandoning a stuck call means ending it.

`wait_content` returns Anthropic's recommended wording, which the API doesn't check. A late result counts whether it is running or final. Pass `0` for a call that wasn't held.